**Worked example: five approvers named, two routed**

Suppose a lawyer using the commercial-legal plugin from Anthropic's claude-for-legal repository asks Claude to run the `stakeholder-summary` skill on a finished contract review. The skill requires a tally of escalations, the findings that must go to an approver, before any summary is produced.

Claude starts with the review memo, checking the routing block at its end and any per-finding "escalate to [X]" tags. In this example there are six tags: two for the Deputy GC, and one each for the CISO, Privacy Officer, CFO and business owner. The skill de-duplicates by approver name, so the Deputy GC counts once and N is 5 rather than 6.

The folder holds two drafts from `escalation-flagger`, the plugin's routing skill, one for the Deputy GC and one for the CFO, so M is 2. Subtracting drafts from named approvers gives N − M = 3 escalations still unrouted.

Claude then places a short block below the "catch" paragraph (the one telling the stakeholder what could surprise them later) and above the action checklist:

```markdown
**Escalation status:** 2 of 5 escalation targets routed. The following have not been routed and require action:
- CISO — [one line on the finding that named them]
- Privacy Officer — [one line]
- Business owner — [one line]
```

The CISO and Privacy Officer stay on the list even if the stakeholder has never heard of them, which the skill notes is often the case. The block faces inward: its reader is the lawyer sending the summary, who needs to know whether all the routing is done.